**Listing recipients, updating them and sending reminders**

Sending a reminder has its own tool, `sendReminder`, in a contract management plugin on the Claude marketplace. Recipients have two: `listRecipients`, whose name points to listing them, and `updateEnvelopeRecipients`, whose name points to updating the recipients of an envelope. The plugin that lists this trio of recipient and reminder tools is Docusign.